Retrying a failed turn in a streaming Claude tool loop should not repeat tool calls that have already finished. The TypeScript SDK's beta tool runner cannot be looped over again once consumed, so the retry needs a fresh runner that knows the history. That history, minus the failed turn, is available as `runner.params`. Declaring the variable with `let` allows it to be replaced.

```typescript
let runner = client.beta.messages.toolRunner({
  model: "claude-opus-5-6",
  max_tokens: 64000,
  tools: [getWeather], // a betaZodTool
  messages: [{ role: "user", content: "Weather in Paris?" }],
  stream: true,
});

// after a failed turn:
runner = client.beta.messages.toolRunner({ ...runner.params });
```